An owner who prefers Notion or Canva but has not connected it receives the default visual artifact instead, along with a statement that the missing connection is the reason. With the connection in place, Notion gets a page in a named destination without anything being overwritten, while Canva gets a fresh Canva Doc every run, titled with the date, with tables converted to lists. Owners who chose docx or md get a DOCX or markdown file with identical content. These delivery rules belong to grow-pipeline in Anthropic's small-business plugin.